The row field `claude_project_id` in a Usage and Cost Analytics API report holds the ID that the project filter expects. Java names it `claudeProjectId`, PHP `claudeProjectID`, and C# and Go `ClaudeProjectID`. A request with `group_by[]=claude_project_id` yields one row per project, and each ID from those rows can go into the filter:

```
claude_project_ids[]=claude_proj_...
```

For an upgraded project, add a separate entry for each of its IDs. Reporting by project is in beta with the header `analytics-usage-cost-2026-08-24`.